**Questions and answers on controlling what a Claude agent spends**

*Can I guarantee that one Claude Managed Agents session never spends past a set amount?*

A session budget is the control for that. It is a hard cap in dollars that applies to a Managed Agents session. Enter the amount in cents, so a $5 limit is "500". Anthropic groups session budgets with the tradeoff levers, those that exchange cost for intelligence, alongside output caps, effort, and model choice. A workspace spend limit is a separate control that serves as the backstop for all the cost levers.

*Should I simply pick the least expensive Claude model?*

The least expensive model can fall short on quality, and the most capable one can be too expensive at scale. A sound choice looks at three things across the Claude model family: capability, speed, and cost. Among the newest models that Anthropic measured, the order from lowest to highest cost and capability is Claude Haiku 5.5, Claude Sonnet 5.5, Claude Opus 5.5, and Claude Fable 5.2, the frontier model. Compare them on cost per completed task.

*A newer version of my model is out. Will it be cheaper?*

It can raise or lower the cost per task, so test the upgrade on your own tasks first. In Anthropic's coding tests, most upgrades cost less per solved task.

*Where can I watch these levers change an actual bill?*

Anthropic's cookbook "Cost optimization on the Claude API" is a notebook that you can run. It starts from a working agent, adds one cost lever per step, and reports the cost per task after each step, which shows what each change contributed. It is at platform.claude.com/cookbook/cost-optimization-cost-optimization.